**Second call after `claude-opus-5-6` asked for a fetch and a shell command**

*First week with the Claude API in Python. I've run my tool and built a list of `tool_result` dicts. The web fetch is still pending. What does the next call look like?*

Guard on the stop reason and a non-empty list, then extend the conversation by two messages:

```python
if response.stop_reason == "tool_use" and tool_results:
    continuation = client.messages.create(
        model="claude-opus-5-6",
        max_tokens=4096,
        tools=tools,
        messages=[
            *messages,
            {"role": "assistant", "content": response.content},
            {"role": "user", "content": tool_results},
        ],
    )
```

`client` is `anthropic.Anthropic()`, `messages` is what you first sent, `response` is the reply, and `tool_results` is your list. Pass the same `tools` as in the first request. A deferred `web_fetch` runs on this call, and its `web_fetch_tool_result` leads `continuation.content`.